**Grouping proxy traffic by `x-claude-code-session-id` behind the Claude apps gateway**

*My plan was to group requests at our proxy using `x-claude-code-session-id`, since Claude Code sends it. The proxy will sit behind the Claude apps gateway. That should work, right?*

No, that header won't reach your proxy. The Claude apps gateway doesn't pass the `x-claude-code-*` headers that Claude Code sends to any upstream, and `x-claude-code-session-id` is one of them. Group requests by developer instead. Set `forward_user_identity: true` on the `provider: anthropic` upstream whose `base_url` is the proxy you operate, on a gateway running Claude Code v2.1.233 or later. The proxy then receives `x-claude-gateway-user-id` (the identity provider's `sub` claim), plus `x-litellm-end-user-id` and `x-claude-gateway-user-email` when the identity provider supplied an email.